Batch processing does not take part in fallback credit, the Claude Messages API beta that reduces the cost of retrying a refused request on another model. The exclusion runs in both directions. A refusal inside a batch returns no credit token, and a batch request can't redeem a token, including one that came from a refusal outside a batch.